To encrypt certain Claude Platform data with a key it owns, an organization begins with a request for access to its Anthropic account team. An admin then goes workspace by workspace and attaches a key, using either the Admin API or the Claude Console. This is the setup path for customer-managed encryption keys, known as CMEK.